Anthropic's Prompt Engineering Interactive Tutorial - Bedrock Edition is organized as 9 chapters followed by an appendix of more advanced methods. Every chapter pairs a lesson with a set of exercises, which gives learners many chances to practice writing and troubleshooting prompts for Claude. The course is intended to be taken in chapter order, and its README directs a new learner to begin at `01_Basic Prompt Structure`.